After Anthropic issues a Safety Notice (a message about your cases) that names a Safety Case, the case can look freshly changed in the beta Safety Cases API of the Compliance API while its bucket copy, the Safety Case file, shows the old time. That's how `updated_at` works: a notice changes the API's value, and only a write of the file changes the file's value. Smaller gaps have a separate cause. Files use whole seconds where the API gives values such as `2026-11-23T18:42:07.106255Z`, and `created_at` in a file may be slightly earlier.